Support agents at an online pet-supply store write replies in a vendor's Claude-based tool, and the store has applied to Anthropic from that vendor's link. A developer now proposes reselling access to the same assistant to independent pet shops, under the same approval.

The approval won't stretch that far. When it comes through a vendor's link, it covers only the company's internal use, and the application asks the company to confirm exactly that. The store's own agents count as internal use. A service for outside shops does not.

Enterprise Frontier Safeguards (EFS), which is in beta, carries a matching limit: it is for the organization's internal use only. The exception is a company that Anthropic approves to offer EFS to its customers, so the resale idea would need that approval before EFS could reach the shops.